The spiffe-helper file is the lowest-code way to give an Anthropic SDK a JWT-SVID, the identity token a SPIFFE workload uses to authenticate to the Claude API, and every SDK language supports it. Its alternative, a token provider, removes the need for spiffe-helper by fetching the JWT-SVID from the SPIFFE Workload API. That alternative has two limits. The Java SDK does not accept it, and the application's language needs a Workload API client library. Mature ones exist as py-spiffe for Python and go-spiffe for Go.